A text editor tool task on the Claude API is a series of round trips. Claude sends a view request, the application sends back the view result, Claude sends an edit request and the application sends back the edit result. After examining the files, and possibly editing them, a supported model such as claude-opus-5-6 closes the task with a complete explanation of what it found and what changes it made.